How does TypeScript code ask a Claude Managed Agents session a question and read everything that comes back? It subscribes, sends, then iterates. The subscription takes the session ID, the message travels in an `events` array with a text content block, and `for await` consumes what the session emits.

```ts
const stream = await client.beta.sessions.events.stream(session.id)
await client.beta.sessions.events.send(session.id, {
  events: [{ type: 'user.message', content: [{ type: 'text', text: 'Summarize /data.csv' }] }],
})
for await (const event of stream) {
  console.log(event.type)
}
```

Because the stream is opened ahead of the kickoff message, so that no early event is lost, the sequence is known as the stream-first pattern.